`group_viewed` is one of the activity types that the Claude Compliance API returns from `GET /v1/compliance/activities`. It records that a group was viewed. The `group_id` string on the activity holds the tagged ID of the viewed group. Alongside it are an `actor` field and the optional `id`, `created_at`, `organization_id` and `organization_uuid` fields.